An analyst, Dele, syncs session transcripts into a database each night and keys every row by its position in the list. After older turns expire, the positions shift and his notes attach to the wrong messages.

The Claude Compliance API gives him a better key. Each message from `GET /v1/compliance/apps/sessions/local/{local_session_id}/messages` has an `id` prefixed `clsm_`. That identifier is stable for as long as the message's turn is retained, and it does not change as older turns age out of the organization's retention period.

One row needs separate handling. The `retention_elapsed` placeholder, the empty message standing in for turns past the retention boundary, has an identifier distinct from every retained turn's. It changes only when further turns age out. Dele can key his rows on `id` and replace the placeholder row whenever its identifier changes.